**Anatomy of a single eval audit finding**

Take an eval that scores answers from a Claude API application by exact string match. An audit notices that one correct answer failed because of a trailing space. The table builds the finding part by part; the file and function names are invented for the example.

| Part | Text in the report |
|---|---|
| Framing | "Something worth looking at is the string comparison." |
| Observation | "Case 31 failed with the right answer plus a trailing space." |
| Evidence | "See `compare_answers` in `grader.py`." |
| Why it might matter | "Formatting differences could be lowering the pass rate." |
| One concrete change | "You might consider normalising both strings before comparing." |
| Offer | "It's a small change, and I can make it." |

**Framing.** The finding is a suggestion, not a ruling. It reports what was seen, why it could matter and one change, then leaves the decision to the eval's owner.

**Evidence.** Four anchors are available: file, function, case ID and transcript line. This finding uses the first three.

**Specificity.** Detail is what lets the owner act. "Some labels may be stale" gives nothing to open or verify. "Case 14's expected answer looks stale - the library changed its default in v3" supplies a case to inspect and a reason to check.

**Offer.** A fix this small should be made, not merely reported. Normalising before comparing sits in the same group as pinning a seed, adding a `status` field, re-drawing the train/test split and randomising A/B.